**Hiding summarization latency has a reasoning cost**

To avoid making users wait, an agent may let a separate worker summarize the conversation and then substitute the result once it is ready. Claude models with preserved thinking, such as Claude Mythos 5.1, bind each thinking block to the messages before it, so the substitution counts as an edit. Every turn produced above the swap point then fails the check. The technique is known as background compaction, and a client can do it append-only solely with the Claude API beta `compact-2026-09-04`.